A beekeeping-supply shop runs a chat helper on Claude Opus 5 that answers questions about hive parts. The owner wants a smaller bill without leaving the Opus family, and asks the developer whether anything newer exists.

Claude Opus 5.6 is the current Opus model. Claude Opus 5 is a legacy model that is still available, but its users should consider migrating. Base prices per million tokens (MTok) are lower on the newer model: $4 input and $20 output, against $5 and $25. Its reliable knowledge cutoff, the date through which a model's knowledge is most extensive and reliable, is also later, at Oct 2026 versus May 2026.

The Claude Opus 5.6 migration guide covers what changes when moving from Claude Opus 5. One difference to plan for is the effort parameter's default on the Claude API, which is `medium` on Claude Opus 5.6 and `high` on Claude Opus 5.